`ip_allowlist_too_many_changes` (status 400) is what the Claude Admin API's beta IP allowlist endpoints return when one write makes over 450 changes, counting each added or removed range as one. Split the work: read the list, send it with up to 450 changes, and repeat from each response until the list matches your target. Add ranges ahead of removing those they replace. Each saved list takes effect, so your own address must be in all of them. If the list is full, old and new ranges can't coexist, so first remove unused ranges or combine several into one broader range.